In Task 2 of Anthropic's initiating-coverage skill, 3-5 years of actuals are entered directly into the Income Statement, Cash Flow Statement and Balance Sheet tabs. Historical years occupy columns, with projected years following them. Claude then calculates historical trends that inform the projection assumptions: revenue CAGR, margin progression, OpEx leverage, working capital patterns and CapEx as % of revenue. A note in Step 1 says assumptions are documented in each tab as blue text inputs, not in a separate tab.